**Verbatim excerpts are inflating my output bill**

*We tell Claude to copy long supporting excerpts into every answer. Those excerpts are a big share of what it writes. Any cheaper way to get quotes on the Claude API?*

Try the citations feature, which might lower your cost. With citations enabled on your documents, the API returns the quoted passage in a field named `cited_text`, and that field does not count toward output tokens. Quotes that you prompt Claude to write out are part of its normal output instead.

Savings are possible rather than guaranteed. Enabling citations slightly increases input tokens because of system prompt additions and document chunking, so compare both approaches on your own workload.